`/deploy` is a slash command supplied by the Vercel plugin for Claude Code. Running it pushes your application to production on Vercel, matching the plugin's listed feature of one-command production deployments. It is one of three commands on the plugin's claude.com marketplace listing, next to `/vercel-logs` and `/vercel-setup`.

```
/deploy
```